**Keeping the file tools from changing a folder of templates**

A folder of templates on a self-hosted Claude Managed Agents (beta) worker may be something the agent should leave unchanged. You can have `write` and `edit` turn down every path beneath it. Shell commands are another matter, because `bash` sits outside this rule and the rule does not amount to a sandbox. The refusal is configured on the tool execution context, `AgentToolContext`, by listing the folder in `read_only_roots` for the Python SDK, `readOnlyRoots` for TypeScript or `ReadOnlyRoots` for Go.